Can you add your own deletion schedule to a Google Cloud Storage bucket that holds Sealed Safety Data for Enterprise Frontier Safeguards (beta)? No. A new lifecycle rule that deletes objects is prohibited, and so is switching off versioning or altering the existing labels, grants, roles and rules. Edits like these put the data at risk and can stop Anthropic from reaching your customer-owned storage. Whatever `customer-bucket-setup-gcs.tf` built should remain exactly as that Terraform file made it.